A Claude API version (the value of the `anthropic-version` header) preserves existing parameters but is not frozen. Without issuing a new version, Anthropic may make four kinds of change:

* add optional inputs
* add values to the output
* change the conditions under which specific error types occur
* add variants to enum-like output values, meaning outputs drawn from a set of named options, such as streaming event types